Design reviews at Helen's company keep going wrong in three ways. Specs arrive in an order that doesn't match the template, someone reopens a choice that was settled in Slack, and conflicting requirements come to light halfway through the meeting. As the engineering manager who chairs the reviews, she wants better documents going in.

When the team assembles a spec in Claude Cowork, three instructions in the prompt address these problems. Naming the section order (for example problem, goals, constraints, proposed solution, open questions, and out of scope) makes the output match the review template with no reshuffling. Asking Claude to quote the source for any decision already made keeps settled questions from being re-litigated. Explicitly asking it to flag anything contradictory brings conflicts to the surface before the review rather than during it.